Andre leaves Claude Code running on his desktop and steers it from his phone while supervising a workshop floor. He wants replies in the style he wrote himself for code reviews, but the phone offers only the built-in choices. His workaround is pasting the style instructions into every message.

His phone connects through Remote Control, where Claude Code's `/output-style` command lists and selects only built-in output styles, because such a turn may not come from the account owner. A custom output style has to be chosen another way.

Andre has two options. He can set the `outputStyle` key in the project's `.claude/settings.local.json`. Or he can walk to the desktop and run the command at the session's own terminal:

```text
/output-style <style>
```

The second option works only if the session has a terminal of its own; otherwise the settings file is the route.